A podcast network generates show notes with the Claude API, and its developer wants a smaller bill without weaker notes. Her draft script loops over every model and, inside that loop, every effort setting, running the full eval (a scored test set) each time.

That nested loop is a full factorial grid. It would find the cheapest acceptable setup, but only by paying for every cell, where a cell is one model tier paired with one effort level, and most cells sit in the expensive corner.

A staircase walk is the better search. She treats model × effort as one surface, with tier on one axis and effort on the other, and fixes a quality floor beforehand. Starting at the top-left cell, she moves monotonically along the edge of the region that clears the floor. Cache health gets re-verified after every step, since a model or effort change can silently invalidate the cache.